**The `document` block for custom content (Python SDK)**

A `document` block becomes a custom content document when its `source` has `"type": "content"` and a `content` list of content blocks. It sits in the user message next to a text block with the question, and `client.messages.create` sends both.

```python
client = anthropic.Anthropic()

response = client.messages.create(
    model="claude-opus-5-6",
    max_tokens=1024,
    messages=[
        {
            "role": "user",
            "content": [
                {
                    "type": "document",
                    "source": {
                        "type": "content",
                        "content": [
                            {"type": "text", "text": "First chunk"},
                            {"type": "text", "text": "Second chunk"},
                        ],
                    },
                    "title": "Document Title",
                    "context": "Context about the document that will not be cited from",
                    "citations": {"enabled": True},
                },
                {"type": "text", "text": "Summarize this document."},
            ],
        }
    ],
)
print(response)
```

Setting `"citations": {"enabled": True}` turns on citations for the document.